Researching a company without moving from one tool to another is the aim Draup gives for its Claude marketplace plugin. Sellers and account teams put a question about an account or an industry to their AI assistant and, as Draup describes it, receive a reply grounded in Draup's proprietary data while staying in the flow of work. The plugin that carries this account and market intelligence into the assistant is Draup for Sales.